One student in a third-grade class works from text read aloud rather than from pictures. Her teacher wants a multiplication check with a dot drawing and asks how that child will know what the drawing shows.

An inline `<svg>` read back as text says nothing about its content, so the `k12-check-for-understanding` skill in Anthropic's anthropics/k12-teacher-skills repository has each figure carry its meaning in words:

```html
<title>4 groups of 3 dots each</title>
<desc>Four squares in a row. Each square contains 3 dots, for 12 dots in total.</desc>
```

The `<title>` names the structure in the terms the item is read in, which is why it says "4 groups of 3 dots each" and not "dice". The `<desc>` adds what a student needs to work the item from that text alone. Both are student-facing, so both are written at the grade's reading level.